Nikolai runs the internal plugin marketplace at an insurance software vendor. After administrators blocked Claude Code plugins that install by running a command, a different command declared by his marketplace, its `headersHelper`, stopped running as well.

That is expected. The managed-only setting `disableCommandPluginSources` blocks the `command` plugin source, which installs a plugin by running a marketplace-declared command on the user's machine. Whenever the key blocks command sources, it also blocks a marketplace's `headersHelper` command. The exception is a marketplace that managed settings declare, so Nikolai asks the administrators to declare his marketplace in the organization's managed settings.

Versions matter when he compares machines. The setting requires Claude Code v2.1.229 or later, while blocking the `headersHelper` command requires v2.1.238 or later. An unset key follows `allowManagedHooksOnly`, which can disable command sources too.